**Q: What should Claude's no-bid call look like under grant-rfp-writer?**

The grant-rfp-writer skill in Anthropic's small-business plugin tells Claude to check for hard disqualifiers before drafting. A hard disqualifier is a mandatory condition the organization fails, such as a past performance requirement in Section L of a solicitation. The skill's made-up example of a good response reads:

```
NO-BID — mandatory past performance requires 3 federal contracts over USD 500k
in 5 years. You have 1 (USD 310k, 2024). Hard disqualifier in Section L.
Recompetes in 2029; two more qualifying contracts makes it a real target.
```

That response does three things. It names the requirement, it states the organization's shortfall against it, and it says what would make the later recompete, when the contract is bid again, a real target.